`max` is the top effort level for adaptive thinking, the Claude Platform feature in which Claude determines whether to think and for how long. At `max`, Claude thinks the most readily and the most deeply of the five levels, and the length of that thinking has just one limit: the request's `max_tokens` value. Even at this level, a given response isn't guaranteed to contain a thinking block.